An infrastructure lead runs code migrations for his company and also maintains the internal listing of its software. His question is whether a coding agent has to stand apart from such systems or can be connected to them.

Spotify connected its agent. It built Honk, a background coding agent running on the Agent SDK, and plugged it into two systems. The first is Fleetshift, Spotify's migration platform. The second is Backstage, its software catalog. These match the two kinds of system the lead looks after, one for migrations and one for cataloging software.

Niklas Gustavsson, Chief Architect & VP of Engineering at Spotify, shared how Honk was plugged into Fleetshift and Backstage in his Code with Claude session in London, and a recording of that session is available.